**Q: I see both `recurrence` and `prior_ncrs_found` in the claude-for-manufacturing NCR contract. Isn't one of them redundant?**

They answer different questions, so both are required. In the plugin's nonconformance report (NCR) contract, `recurrence` judges whether a fix held, and `prior_ncrs_found` says whether the problem happened before. The second is an integer that counts the prior NCRs the search found on the same part, defect, process or supplier, and it is filled in whatever value `recurrence` holds. One exclusion applies to the count: an NCR whose part label failed the dataset's NCR-to-work-order check is not counted.